A freelance consultant named Tobias missed a September session on giving Claude tools in Microsoft Foundry. He found another listing for it and wondered whether the presenters would be speaking live, and whether he could get a question about his client's setup answered.

That listing of "Claude in Microsoft Foundry: Tool Integrations in Practice" on claude.com was marked as a pre-recorded event: a rebroadcast of the session held on 3 September. The presentation he would see was therefore a recording of that earlier session. His question still had a place, because the listing said that Anthropic team members would be in the chat live to answer questions. The way to ask was to post in the chat during the rebroadcast.